A podcast platform needs a low-cost model to tag episode titles and a recently informed one to write show notes. Its developer compares the current Claude lineup on base price per million tokens (input / output) and on reliable knowledge cutoff, the date through which a model's knowledge is most extensive and reliable.

Claude Fable 5.2 costs $8 / $40 and has a June 2026 cutoff. Claude Opus 5.6 costs $4 / $20 with an October 2026 cutoff. Claude Sonnet 5.6 shares October 2026 at $2 / $10. Claude Haiku 5.5 is priced from $0.10 / $0.50, with a June 2026 cutoff.

On price alone, Claude Haiku 5.5 has the lowest starting rate for tagging. For the latest knowledge, Claude Opus 5.6 and Claude Sonnet 5.6 tie, and Claude Sonnet 5.6 costs half as much.